`mcp.json`, `client.json` and `oauth.json` are MCP Inspector v2 files that are kept free of credentials. The Inspector puts those credentials in its secret store instead, so the three files can be shared, committed or synced without leaking them. One field is an exception: `headers` are not treated as secrets. They are saved in `mcp.json` exactly as written, so an API key or a static `Authorization` value placed in a header remains in the file.